**Q: If I add OKX-Global-ATK-Simple to Claude, it'll be able to place trades on my OKX account, right?**

No. The Claude marketplace listing for OKX-Global-ATK-Simple says that its OKX connector "enables read-only access to one of the largest crypto exchanges." Read-only means the connector retrieves information from OKX and doesn't change anything there, so placing an order falls outside what it offers. Everything the listing describes is a form of reading: querying prices, exploring yields, screening the market, scanning news and monitoring a portfolio. As for size, "one of the largest crypto exchanges" is the listing's own description of OKX.